**Two edits before sending a plain schema to Claude**

An unsupported JSON Schema feature left in a schema makes the Claude API answer a structured outputs request with a 400 error, so strip such features first. Structured outputs is the feature that makes Claude's response follow the schema you send. The second edit touches every object in the schema, with none skipped: set `additionalProperties` to `false`.

```json
{
  "type": "object",
  "properties": {"title": {"type": "string"}},
  "required": ["title"],
  "additionalProperties": false
}
```